A museum's audio-guide team is ordering the tickets for its move from Claude Opus 5.5 to Claude Fable 5.2. Its organization has an older arrangement with Anthropic under which data isn't retained, and nobody knows where that belongs in the plan.

It belongs first. The arrangement is legacy zero data retention (Legacy ZDR). Claude Fable 5.2 requires 30-day data retention and isn't available under Legacy ZDR unless Anthropic expressly authorizes it. Before anything else, the team either enables 30-day retention for the workspace or confirms eligibility with its Anthropic account team. Skipping the step means that, on the Claude API, every request to Claude Fable 5.2 returns a 400 `invalid_request_error`. Once retention is settled, the model ID in the Python code can change:

```python
model = "claude-opus-5-5"  # Before
model = "claude-fable-5-2"  # After
```